**How to Analyze a Conversion Funnel**

These steps come from the metrics-review skill in the product-management plugin of Anthropic's knowledge-work-plugins repository, which defines conversion as the percentage of users who move from one stage to the next.

1. **Pick the funnels that apply.** The skill names five common ones: visitor to signup, signup to activation (the key value moment), free to paid (trial conversion), trial to paid subscription, and monthly to annual plan.

2. **Map the whole funnel and measure every step.** Step-by-step funnel conversion is an L2 metric in the skill's hierarchy, meaning a detailed diagnostic metric used to investigate a change in an L1 health indicator.

3. **Find the biggest drop-off points.** The skill treats these as the highest-leverage improvement opportunities.

4. **Segment.** Break conversion down by source, plan and user type, because different segments convert very differently.

5. **Bring in the other L2 metrics.** They are feature-level usage and adoption; segment breakdowns by plan, company size, geography or user role; performance metrics such as page load time, error rate and API latency; and content-specific engagement.

6. **Track conversion over time** to see whether it improves as the experience is iterated on.

The paid steps connect to the L1 monetization group, which asks whether value is translating to revenue. It contains free-to-paid conversion rate (for freemium products), MRR or ARR (monthly or annual recurring revenue), ARPU or ARPA (average revenue per user or account), expansion revenue from existing customers, and net revenue retention, which counts both expansion and contraction. How users feel is covered by a different L1 group, satisfaction: NPS (Net Promoter Score), CSAT (Customer Satisfaction Score), support ticket volume and resolution time, and app store ratings and review sentiment.